A designer prototyping an agent wants it to drag a file across the desktop and needs to know whether the sample code supports that. In the Computer Toolset Quickstart from Anthropic's anthropics/claude-quickstarts repository, the example driver, which executes the model's desktop calls, does not.

It implements ten tools: `screenshot`, `left_click`, `right_click`, `double_click`, `triple_click`, `mouse_move`, `scroll`, `type`, `key` and `wait`. It leaves out seven: `zoom`, `left_click_drag`, `left_mouse_down`, `left_mouse_up`, `middle_click`, `hold_key` and `cursor_position`. Dragging is on the second list, so she would need a driver that adds it.

The rest comes from the Anthropic SDK rather than the driver. The SDK supplies the tool schemas, the tool runner, and the refusal of any tool the driver doesn't implement.